**Half a sentence in the conversation log**

The logs of a crossword-publishing tool show assistant messages that break off mid-word. Claude starts slow grid-filling jobs there as async tools (calls that run in the background and report later) on the Messages API, and the loop saves every response without asking why it ended.

Anthropic's Python example of an async tool loop, which calls `claude-opus-5-6` with `max_tokens=1024`, accepts exactly two values of `stop_reason`: `tool_use` and `end_turn`. Any other value, `max_tokens` for example, makes it print the reason and return. That response never reaches `messages`.

```python
if response.stop_reason not in ("tool_use", "end_turn"):
    print(f"Claude stopped early: {response.stop_reason}")
    return
```

The check comes right after the `text` blocks are printed and before any tool call is handled. When the output reads `Claude stopped early: max_tokens`, the fix is to raise `max_tokens` in the request.